For a sports-recap generator, one engineer proposes three Claude models voting on drafts, and another suggests passing a single chat back and forth between a large and a small model. Both hope to cut spend.

Anthropic has measured exactly two shapes in which two Claude models can beat one. In the advisor shape, a cheaper executor runs the loop and consults a frontier model on hard decisions. In the orchestrator shape, a frontier model plans and delegates bulk work to cheaper workers. Voting is neither.

Adopting either shape is an architecture change and has to be validated as one, as its own diff, with pass rate and cost per task measured against the previous configuration. Any design that routes one conversation between models also inherits model-switch costs on the Claude API: the prompt cache starts cold, and where the new model cannot read the old one's thinking blocks, that reasoning is lost.